**The first host went back, an added host may not have**

An operator reverted a Claude Enterprise MCP tunnel to its earlier certificate authority (CA) but can't confirm what the proxy on an added host serves. It might still present a certificate from the newer CA, and revoking a CA in use fails requests immediately. Completing the return on every host before building the list settles the matter. Otherwise, the operator writes the new CA's fingerprint onto the in-use list. Research preview tunnels use this procedure only on release 3.0.0 or later.